**Why Google asks about all your spreadsheets or about triggers**

A Google prompt to let Claude create spreadsheets and read, change and delete any spreadsheet you can open corresponds to native Google charts in Slides. A prompt about creating triggers (which run code without you starting it) corresponds to auto-open in Docs and Sheets. Users of the Claude for Google Workspace beta may see either request whether or not they have the feature. Whatever you allow in one of the three apps should be regarded as allowed in the other two.